On his first week as the only engineer at a bicycle-rental startup, Kwame inherits a Supabase database with no documentation. He wants to see what tables and add-ons it has, what changes were made before he arrived, and whether anything is going wrong.

The Supabase connector gives Claude the tools to answer him. `list_tables` shows the tables, `list_extensions` shows the extensions, and `list_migrations` shows the migrations, which are changes to the database's structure. To make changes or ask questions of the data, it provides `apply_migration` and `execute_sql`, the latter running SQL on the PostgreSQL database. For troubleshooting there are three more tools: `query_logs`, `get_issues` and `get_advisors`. Kwame adds the connector from the Claude marketplace and starts by asking Claude to list the tables.